Priya needs to add a waitlist to the class-registration app she builds for a community center. Her habit has been to describe the feature in one message and accept whatever comes back, then spend the afternoon reshaping it to fit the rest of the app.

Claude Code has a recommended three-step workflow for building a feature like this:

1. **Feed context into Claude.** Priya identifies the files relevant to the waitlist and asks Claude to read and analyze them.
2. **Tell Claude to plan a solution.** She asks it to think through the problem and create a plan, saying specifically not to write code yet.
3. **Ask Claude to implement the solution.** Once the plan is solid, she asks for the code.

In the last step, Claude writes code based on the context and planning work the two of them have already done together.